When Lena types `ssh devbox` in a terminal, her config does extra work: it forwards her key agent and a port, forwards X11 for a plotting tool, and runs a `RemoteCommand` that drops her into a container. After she connects to the same host from Claude Desktop, she finds herself outside the container with those forwards missing.

This is how an SSH session in Claude Desktop behaves. The session runs Claude Code on the remote machine, and Desktop does use settings from her `Host` entry, such as `IdentityFile` and `ProxyJump`. Two things differ from a terminal login. Desktop turns off agent, port, and X11 forwarding on its connection to the remote machine, and it skips `RemoteCommand`. With agent forwarding off, Lena sets up a Git credential on the remote machine for commands such as `git push`, then starts a new session.